**When raw recording is unavailable to a Zoom Linux bot**

A bot on the Zoom Meeting SDK for Linux may find at runtime that it cannot start raw recording, signalled by `CanStartRawRecording()` returning something other than `SDKERR_SUCCESS`. For that case, the Meeting SDK Linux guide in the partner-built Zoom plugin tries local recording instead. The fallback has its own check: `CanStartRecording(true)` must return `SDKERR_SUCCESS` before the recording controller is asked to run `StartRecording(time, path)`.

```cpp
SDKError canRecord = record_ctrl->CanStartRawRecording();
if (canRecord != SDKERR_SUCCESS) {
    if (record_ctrl->CanStartRecording(true) == SDKERR_SUCCESS) {
        record_ctrl->StartRecording(time, path);
    }
}
```